Two steps in bringing an organization's own key to Claude Platform, adding the encryption key and attaching it, can be carried out with API calls. The key in question is a customer-managed encryption key (CMEK), held in the customer's cloud key service and used by Anthropic to encrypt certain data at rest. Attachment is permanent, since the key can't be removed or replaced afterward. The interface that offers both steps on Claude Platform is the Admin API.